A developer building an internal assistant for a game studio wants Claude to check how much disk space the build machine has left. She types the question, expecting Claude to reach the machine somehow, and wonders where the command would actually execute.

The Claude API's bash tool fits this goal, and the command executes in her own application. Bash is a client tool, meaning that Claude never runs commands itself. Once the tool is included in a request, Claude answers with a `tool_use` block that names the shell command it wants. Her application runs that command in a bash session that it owns, then sends the output back to Claude in a `tool_result` block. Claude chooses the command, while the shell process, the timeout and the safety checks all belong to her code.